**Q: I'm building a web app where each person connects their own Zoom account and my app does things as them. I think that calls for the Authorization Code flow rather than Server-to-Server OAuth. Have I got that right?**

Yes. The partner-built Zoom plugin in Anthropic's knowledge-work-plugins GitHub repository has an authentication-flows guide in its rest-api skill, and that guide describes User OAuth, also called the Authorization Code flow, as the flow for apps that act on behalf of individual Zoom users. Its flow table pairs Authorization Code with user-facing web apps and a user consent step. Server-to-Server OAuth is listed for a different job: backend automation, bots and integrations that involve no user interaction.